**Q: We export Claude Code OpenTelemetry data. Which events tell me what plugins people install, and which ones are actually on in their sessions?**

Two events cover those two questions. `claude_code.plugin_installed` shows which plugins get installed and where they come from. `claude_code.plugin_loaded` fires once for each enabled plugin at session start, so counting it shows which plugins are active and in how many sessions.

Watch the names: for plugins that are neither built in nor from official-tier marketplaces, Claude Code by default omits `plugin.name` and `marketplace.name` on `plugin_installed` and sets both to `third-party` on `plugin_loaded`. Setting `OTEL_LOG_TOOL_DETAILS=1` on the exporting machines gives real names on both events.